# Porting notes: a self-run MCP tool loop, from Python to other SDKs

**Why this loop exists.** Our admin turned off **Allow access to the MCP connector**, the organization setting for the beta connector that reaches remote Model Context Protocol (MCP) servers through `mcp_servers`. That setting does not touch MCP clients we run ourselves, so Claude still gets MCP tools through our own client and the Anthropic SDK's client-side MCP helpers.

**The Python original.** Here `mcp_client` is an initialized MCP session. The tool runner executes the converted tools automatically, and `until_done()` hands back the final message.

```python
client = AsyncAnthropic()
tools_result = await mcp_client.list_tools()
runner = client.beta.messages.tool_runner(
    model="claude-opus-5-6",
    max_tokens=1024,
    messages=[{"role": "user", "content": "What tools do you have available?"}],
    tools=[async_mcp_tool(tool, mcp_client) for tool in tools_result.tools],
)
final_message = await runner.until_done()
```

**What changes per language**

| SDK | Tool converter | Conversion failure |
| --- | --- | --- |
| Python | `async_mcp_tool(tool, mcp_client)` | `UnsupportedMCPValueError` |
| TypeScript | `mcpTools(tools, mcpClient)` | `UnsupportedMCPValueError` |
| Java | `BetaMcp.mcpTools(tools, mcpClient)` | `AnthropicInvalidDataException` |
| C# | `BetaMcp.ListToolsAsync(mcpClient)` | `AnthropicInvalidDataException` |
| Go | `mcp.NewBetaTools(tools, session)` | `UnsupportedValueError` |

Go needs the most care, because its failure is returned as an error value while the other SDKs throw. The trigger is the same everywhere: the conversion functions met an MCP value that the Claude API doesn't support, which can be a content type, a MIME type or a resource link. Every port should resolve resource links with the MCP client before calling a converter.

The Rust SDK has no client-side MCP helpers, so this loop cannot be ported there with helpers.